Claude for PowerPoint supports iterative refinement, meaning prompts that tighten or restructure a deck that already exists. A user of the add-in might write:

- "Simplify the text on slide 3, it's too dense."
- "Combine slides 5 and 6 into a single summary."
- "Make the recommendations section more visual."

Changes should always be reviewed before the work is finalized.